**Q: My TypeScript tool renders a temperature chart. Can one call give Claude the picture and the precise values behind it, or do I need two tools?**

One call can carry both. In the Claude Agent SDK, put the chart in the `content` array as an image block, and put the data points in `structuredContent`, an optional JSON object for exact values. Here `chartPngBuffer` is a `Buffer` holding the rendered PNG bytes:

```typescript
return {
  content: [
    {
      type: "image",
      data: chartPngBuffer.toString("base64"),
      mimeType: "image/png"
    }
  ],
  structuredContent: {
    series: "temperature_2m",
    unit: "fahrenheit",
    points: [62.1, 63.4, 65.0, 64.2]
  }
};
```

When the `tool()` handler succeeds, Claude receives the JSON plus the image. Any text blocks in `content` would be replaced by the JSON. This pattern doesn't carry over to Python's `@tool` decorator, which doesn't forward `structuredContent`.